**Q: Fixed one SQL injection. What should the model look for next?**

Variants, at two levels, per Anthropic's guide "Using LLMs to secure source code" (May 27, 2026). The first level is the same pattern: other call sites, or copies of the same buggy code elsewhere in the codebase. The second level is the same class of bug. The guide's own example matches yours, since a codebase with one SQL injection vulnerability tends to have more of them. After the variant search, update your threat model, which defines what counts as a vulnerability in your system, with the validated findings and patches. The guide describes that update as closing the loop.